# Decision guide: choosing a replacement for Claude Opus 4.5

Anthropic deprecated Claude Opus 4.5 (`claude-opus-4-5-20251101`) on November 23, 2026. A deprecated model still works but is no longer recommended, and it has a retirement date after which requests to it fail. On the Claude API, that date for Claude Opus 4.5 is January 22, 2027. Two replacements are recommended: `claude-opus-5-6` and `claude-opus-5-5`.

**Does the retirement affect my application?** It does if your Claude API requests name Claude Opus 4.5 in either form. The model has a dated ID, `claude-opus-4-5-20251101`, and an ID without a date, `claude-opus-4-5`. Both refer to the same model and retire together, so switching to the shorter ID gains no time. Claude Sonnet 4.5 followed the same pattern: `claude-sonnet-4-5` was retired along with `claude-sonnet-4-5-20250929`.

**Which of the two replacements should I pick?** The two options have an order of preference:

| Situation | Move to |
| --- | --- |
| Your organization can meet the data retention requirement of Claude Opus 5.6 | Claude Opus 5.6, `claude-opus-5-6` |
| Your organization can't meet that requirement | Claude Opus 5.5, `claude-opus-5-5` |

Claude Opus 5.6 is the first choice, and Claude Opus 5.5 is the alternative for organizations in the second row.

**What do I need to change?** Start with the Claude Opus 5.6 migration guide, which lists the changes for leaving Claude Opus 4.5. That guide is useful whichever row you landed in, because most of its changes also apply to Claude Opus 5.5. The page "What's new in Claude Opus 5.6" describes how the two models differ.

Test your application on the chosen model well before January 22, 2027.